An old hotel reservation system accepts guest notes of at most 40 characters. A concierge assistant built on Claude calls a tool that writes to it, and the developer put the limit in the tool's schema. Some writes still fail because the note is too long.

Structured outputs in the Claude API have two parts: JSON outputs (`output_config.format`), which shape Claude's response, and strict tool use (`strict: true`), which validates tool names and inputs against a schema. The API doesn't enforce string lengths or some nonstandard schema keywords in either part. A note can therefore arrive in the right field, as a string, and still run past 40 characters.

The concierge code has to measure the note itself before passing it to the reservation system. The same check belongs on any length-limited string, or any value governed by an unenforced keyword, that comes back in a JSON output.